Three Claude models are labeled "Available" and two are labeled "Deprecated" for the option of setting a reasoning token budget on each request. The first group is Claude Haiku 4.5, Claude Opus 4.5 and Claude Mythos Preview, and the second is Claude Sonnet 4.6 and Claude Opus 4.6. How many of them appear depends on the platform serving the request, from one model to all five. The option is called extended thinking, a legacy Messages API setting written as `thinking.type: "enabled"` plus `budget_tokens`. Adaptive thinking is the recommended alternative on models that accept it.